**Several people, one paying customer: which user profile to link in Claude Platform**

Suppose three people who use your product all work for one company, each has a user profile of their own, and the company wants its Claude organization to pay for their Claude API usage. You can't link all three profiles, because Linked billing, a beta feature of Claude Platform, allows a single profile per organization. The approach Anthropic recommends is an organization-level profile: create one more user profile for the company, and have the company approve the link for it.